A ski-resort staffing scheduler runs Claude Opus 4.6 on Microsoft Foundry and shows managers brief progress lines during reasoning. The team is adding a second deployment on Amazon Bedrock's `bedrock-runtime` endpoint and asks whether the lines will carry over.

The lines are thinking titles, a Messages API feature requested by streaming with `thinking.display` set to `"titles"` and the `thinking-display-titles-2026-12-01` header. They are in beta on:

- Claude API
- Amazon Bedrock, including `bedrock-runtime`
- Claude Platform on AWS
- Claude Models on Google Cloud, Anthropic managed and Google managed
- Microsoft Foundry

One exception affects this move. On `bedrock-runtime`, Claude 4.6 and earlier models, Claude Opus 4.6 among them, might reject the beta header with a 400 error. If that happens, the Bedrock deployment should omit the header and use another display value, since `"titles"` without the header also returns a 400.